**Code review: fetcher and writer tool sets (Claude Managed Agents, Python)**

This change configures two subagents for a multiagent session in Claude Managed Agents (beta). A fetcher reads the web, and a writer changes files.

```python
fetcher_tools = [{
    "type": "agent_toolset_20260401",
    "default_config": {"enabled": False},
    "configs": [
        {"name": "web_fetch", "enabled": True,
         "allowed_domains": ["help.example.com"]},
        {"name": "web_search", "enabled": True},
    ],
}]

writer_tools = [{
    "type": "agent_toolset_20260401",
    "default_config": {"enabled": False},
    "configs": [
        {"name": "write", "enabled": True,
         "permission_policy": {"type": "always_allow"}},
    ],
}]
```

**Missing allowlist.** Both web tools on the fetcher need `allowed_domains`, and `web_search` has none. Please add it, and state a short result format in the fetcher's system prompt. Even with both lists, part of what the fetcher reads can leave through its search queries or go to the sites that `web_fetch` may open.

**Policy on `write`.** The writer correctly has no web tools, but it can still receive web text, because the lead agent can copy fetcher output into the writer's task. Change the entry to `auto` or `always_ask`:

```python
{"name": "write", "enabled": True,
 "permission_policy": {"type": "always_ask"}}
```

With `always_ask`, a person approves each call.

**The lead.** Confirm that the agent the session runs has no built-in tools and that both subagents are named in `predefined_agents` under its `subagents`.

**The isolation claim.** The change description says that the fetcher and writer have separate files and credentials. They do not. A multiagent session has one sandbox, and its files and vault credentials are common to all of its agents, so only tools and conversations are divided. If that claim is a requirement, run two sessions with separate environments and vaults, and let the application pass nothing between them except fixed fields like an order ID.